**Why a C# client sets its credentials to `null` and passes a key anyway**

A gateway that only reads `X-Api-Key` misses a key given through `ApiKey` in version 13 of the `Anthropic` C# package, which sends it to the Claude API as a bearer token. So the key goes in by another route, and both credential properties are cleared so that nothing from `ANTHROPIC_API_KEY` or `ANTHROPIC_AUTH_TOKEN` is sent too.

```csharp
AnthropicClient client = new(new ClientOptions { ApiKey = null, AuthToken = null, ExtraHeaders = new Dictionary<string, string> { ["X-Api-Key"] = apiKey } });
```

That other route is the `ExtraHeaders` dictionary.